In self-hosted Claude Managed Agents, `inference.gateway.streaming` marks the single exception to streaming. The server streams model replies unless two conditions hold together: it uses the `gateway` provider, and this setting is off. With any other provider, replies stream. The setting is off by default for the `bedrock-invoke` and `vertex-raw-predict` formats, so a server that uses either format receives replies without streaming unless someone turns the setting on.